A finance director objects when her Claude Admin, Kenji, proposes polling the team during month-end close. Her analysts run long jobs in Cowork, and she pictures a pop-up cutting one off halfway through.

Kenji can reassure her, because surveys in Claude never interrupt a running task. A live survey reaches users in its audience as a small card that waits for a natural break in their work. In Cowork, that break falls between tasks. In chat, the card appears after a reply. An analyst whose Cowork task is still running won't be stopped by it.

Kenji sets the survey up in Analytics > Surveys and chooses whether it appears in Cowork, Chat, or both. Surveys are in beta for Enterprise plans, and organizations using customer-managed encryption keys (CMEK) can't use them while the feature remains in beta.